Survey drones land at dusk, and only then does a mapping firm's report writer make its first Claude API call of the day. The service has been up since morning without complaint, yet that call dies with a file-not-found error.

The service signs in with Workload Identity Federation: the Anthropic SDK reads the identity provider's JWT from the path in `ANTHROPIC_IDENTITY_TOKEN_FILE` and exchanges it for an Anthropic token. The SDK opens that file lazily, at exchange time, so a path that does not exist surfaces on the first request.

The developer confirms two things: that the projected-token volume holding the JWT is mounted, and that the variable's path matches the file's location. Here a typo had dropped `.com` from the directory name:

```bash
export ANTHROPIC_IDENTITY_TOKEN_FILE=/var/run/secrets/anthropic.com/token
```